**Hi all! My manager worries a Claude support chatbot might commit us to a deal, gossip about our roadmap, or bring up a rival company. Does Anthropic's sample bot address any of that?**

All three. The Python Acme Insurance example has a prompt constant named `ADDITIONAL_GUARDRAILS`, and rules 3 through 5 match your manager's list:

```text
3. Do not speculate about future product offerings or company plans.
4. Don't make promises or enter into agreements it's not authorized to make.
You only provide information and guidance.
5. Do not mention any competitor's products or services.
```

Rule 3 covers the roadmap, rule 4 covers unauthorized commitments, and rule 5 covers rivals. Rule 4 also states the bot's scope in positive terms: information and guidance only. These lines are plain prompt text, joined with the product context and sample conversations.